**Architecture decision record: model for the support ticket router**

*Status:* accepted.

*Context.* Our store receives a steady, high volume of short tickets. The router sends each one to the Claude API and gets back a category that decides which queue receives it. Choosing a Claude model for this job means weighing three things against each other: what it costs, how accurately it labels tickets, and how quickly it responds.

*Decision.* We will use Claude Haiku 5.5, model ID `claude-haiku-5-5`, with effort set to `low`. Among current Claude models, Haiku 5.5 is the quickest and the most cost-effective, and at `low` effort it copes with simple, high-volume work of which classification is a typical case. In the Python SDK the call looks like this, where `classification_prompt` holds our prompt with the ticket text inserted:

```python
message = client.messages.create(
    model="claude-haiku-5-5",
    max_tokens=2048,
    output_config={"effort": "low"},
    messages=[{"role": "user", "content": classification_prompt}],
)
```

*When to reopen this decision.* The larger Sonnet model becomes a candidate if any of these turns true:

1. Labeling a ticket starts to demand deep subject matter expertise.
2. Our list of intent categories becomes large.
3. Choosing a label requires complex reasoning.

None of the three describes our tickets today.

*Visibility.* When an engineer wants to see how Claude arrived at a label, the request can add `thinking: {"type": "adaptive", "display": "summarized"}`. A summary of that process then arrives in the response's `thinking` blocks.

*Consequence.* Any tool that displays those summaries must accept an empty result. Claude can skip thinking when a ticket is simple, so some responses will contain no `thinking` block at all.